Priya, a student teacher, has a single math standard and room for three questions. The standard contains several smaller targets, and she suspects that grabbing whichever appears first is a poor way to choose.

The k12-check-for-understanding skill in anthropics/k12-teacher-skills agrees with her. When the Learning Commons Knowledge Graph connector is available, it has Claude call:

```
find_learning_components_from_standard(caseIdentifierUUID)
```

Here `caseIdentifierUUID` is the identifier stored when the standard was resolved. The call returns learning components, the granular learning targets that make up the standard. The skill treats them as candidate scope anchors, the possible focal points for a 1–3 item check. It has Claude review all of them, on the grounds that the first one returned is not the most assessable.